**I expected the Claude API to reject my incomplete request with an HTTP error, so my try/catch is around `create()`. Instead the program dies earlier with `IllegalStateException`. Where is it coming from?**

It comes from `build()`. In the Anthropic Java SDK, a builder's `build()` method normally throws an `IllegalStateException` when a required body parameter or property was never set, so the failure occurs while the request object is being constructed. This code triggers it, because `maxTokens` is required and unset:

```java
MessageCreateParams params = MessageCreateParams.builder()
    .addUserMessage("Hello, Claude")
    .model(Model.CLAUDE_OPUS_5_6)
    .build(); // throws IllegalStateException
```

Adding `.maxTokens(1024L)` to the chain fixes it. If an omission is deliberate, passing `JsonMissing.of()` to the builder method forcibly omits a required parameter, though that works for only some of them. `create()` still throws when `model` or `maxTokens` is omitted that way.